Reordering two imports once broke the startup of Kwame's logistics service, and nothing in either file hinted that the order mattered. He wants Claude to know about this hidden link before it edits that code.

The claude-md-improver skill, in Anthropic's CLAUDE.md Management plugin, has update guidelines that recommend documenting package relationships in CLAUDE.md, the project notes that future Claude sessions draw on. The stated reason is that this is architecture knowledge that isn't obvious from code. Two kinds of relationship appear in the guidelines' example: one module needing another to be initialized first, and import order mattering in a particular file.

```markdown
## Dependencies

The `auth` module depends on `crypto` being initialized first.
Import order matters in `src/bootstrap.ts`.
```

Kwame writes two similar sentences, substituting his own module names and the path of his startup file.